Each time the Anthropic SDK refreshes a federated Claude API token, it goes back to disk for the identity JWT. That is how it follows projected tokens as they are replaced, such as Kubernetes service-account tokens, which are swapped out well ahead of `exp`. The reread does not help if nothing has changed: a JWT with a `jti` claim is single-use by default, and finding the already exchanged token produces `jti_reused`. The file that Workload Identity Federation workloads use for this is the one named in `ANTHROPIC_IDENTITY_TOKEN_FILE`.